The `messages` array in a Claude Messages API request holds the conversation turns, and two rules govern its order. Its first entry must have the `user` role. Strict alternation after that is not required: back-to-back messages with the same role are accepted, and the API combines them into a single turn. The array below is valid, and its two `user` entries become one turn.

```python
messages = [
    {"role": "user", "content": "Here is my draft paragraph."},
    {"role": "user", "content": "Please shorten it."},
]
```